Devraj runs an evening coding club at a public library and wants to plan a term on Claude. He needs to know how many sessions Anthropic's beginner material would fill and what each would teach.

Anthropic's "Anthropic API fundamentals" course, in the GitHub repository anthropics/courses, has six notebook tutorials. They are listed in this order:

1. Getting an API key and making simple requests
2. Working with the messages format
3. Comparing capabilities and performance of the Claude model family
4. Understanding model parameters
5. Working with streaming responses
6. Vision prompting

One notebook per evening gives Devraj six sessions, running from a first simple request to vision prompting. Together the notebooks cover the essentials of working with Claude models and the Anthropic SDK. He can find the list in `anthropic_api_fundamentals/README.md`. Tool use and prompt evaluations are separate courses in the same repository.